**Review comments on a draft Claude Enterprise admin runbook**

The draft below was written for a company whose main organization has a sales-assisted, usage-based Claude Enterprise plan and whose subsidiary has an Enterprise organization without usage-based seats. Three steps need correction.

> Step 2: Save the corporate card in Organization settings > Billing so that invoices are paid automatically.

This step won't work on a sales-assisted plan. The payment method settings on that page apply only to self-serve Enterprise plans. Replace the step with a request to the Anthropic account manager, who arranges automatic card charges for future invoices with the billing team. Add a cash-flow note too: once automatic payment is active, the card is charged on the invoice date, not at the end of the payment term.

> Step 5: Set spend limits to "unlimited" during the pilot so that usage isn't billed.

Owners can choose "unlimited," but it only removes the cap on spending. Everything consumed is still billed. No setting disables billing for usage, because usage-based pricing is a core part of the Enterprise plan. If the aim is to control the pilot's cost, set a limit instead of removing it.

> Step 8: Collect the full "Blocked by a spend limit" view from both organizations.

That section, at the top of Organization settings > Usage, shows how often members reach their spend limits, and it is built for usage-based Enterprise plans. The main organization gets the full view. The subsidiary, having no usage-based seats, sees only how many members are blocked or near their limit right now, so limit its part of the step to those counts.